**Q: Does filtering on `claude_meetings` capture all the org-level work Claude Meetings has done?**

Not all of it. In the beta Analytics API of the Claude API, the `claude_meetings` value of `BetaAnalyticsProductFilter` means work that Claude Meetings runs for the organization rather than for a user account. Some of that organization-level work is reported under `claude_code` instead. This includes work from before the organization's reports began to show `claude_meetings`, so older Claude Meetings work can sit under the Claude Code value. That earlier work is one included case, and it is not described as the only one.